Tracing with OpenTelemetry, abbreviated OTel, is built into the Claude API and the Anthropic SDK. It follows Messages API requests, tool uses, and Managed Agents sessions. Developers use the resulting traces to debug requests that failed or ran slowly, and to keep track of two ongoing measures, latency and token spend.